Before a warehouse team links its shipping account to Claude, the IT administrator is compiling a spreadsheet of everything the integration lists. Most entries fall into large groups, but she notices a few that stand alone and wants their exact names.

In the Claude marketplace listing for the Sendcloud plugin, these three tools each appear as the only entry under their prefix:

```
auth_OAuth2TokenExchange
carriers-dp_scp_post_dp_carrier_finalize_order
compat_scp_post_compat_shipping_options
```

By their names, the first concerns an OAuth2 token exchange, the second finalizing an order under the `carriers-dp` prefix, and the third shipping options under the `compat` prefix. They sit alongside the plugin's analytics, brands, contracts, duties-and-taxes, dynamic-checkout and event-subscriptions tools. For her review, the listing also states that access follows the user's existing Sendcloud permissions.